**Sentence-based chunking**

Sentence-based chunking builds the retrievable pieces of a RAG (Retrieval Augmented Generation) pipeline out of groups of sentences. The Claude Academy course "Claude with Amazon Bedrock" credits it with a good balance of context and meaning, and says it works well for most prose. Its weak spot is code or technical documents that use periods in unexpected ways, where it can struggle.